From memory, a developer at a solar installer lists the numbers for a savings pitch: overnight proposal drafts at half price, and a modest surcharge for storing reusable prompt text. The proposals come from the Claude API, and finance will hold him to the result.

His figures refer to two features. Batch processing has been quoted at a 50% discount, for traffic that no one is waiting on. Prompt cache writes have been quoted at 1.25x, or 2x with the 1-hour cache duration. Multipliers like these are current only as of the time they were written down.

Before computing any savings ceiling, meaning the most that a lever could save, he should open the Pricing page and confirm each multiplier. The cache-read rate needs the same lookup for his specific model, since it differs by model. Even with confirmed rates, a ceiling is a planning number until measured runs back it.